Finn is the AI assistant of the European neobank bunq. It launched in 2023 as a conversational assistant that helps users search their finances and navigate the bunq app. According to Anthropic's bunq customer story, the bank then went beyond basic assistance and built a multi-agent system that can securely act on behalf of users if they ask it to. That system investigates issues, processes documents and executes complex banking operations.